**Browser use tool results, grouped by member**

The browser use tool (`browser_toolset_20260801`) in the Claude API expects one of three result types, depending on which member tool Claude called:

- `screenshot` and `zoom` require an `image` block.
- `new_tab`, `list_tabs`, `switch_tab`, and `close_tab`, the tab-management members, return exactly one `browser_state` block.
- Every remaining member returns a `text` block, containing either its output or a brief acknowledgment such as `Clicked element ref_2.`